A new learning series on applied AI for small businesses was the goal of a partnership Anthropic announced with its fall update to Claude for Small Business. By Anthropic's account, the partner is a widely recognized leader in practical education for small business owners and has helped more than 19,000 entrepreneurs across the United States. That partner is Goldman Sachs 10,000 Small Businesses.